A graduate student has cloned Anthropic's `claude-quickstarts` repository to try the example that turns a document collection into a wiki for agents. He opens `managed-agents/knowledge-wiki`, sees several files and folders, and cannot tell which one he is supposed to execute.

The file to run is the notebook `distill_documents_into_knowledge_wiki.ipynb`. It is the runnable artifact of the knowledge-wiki quickstart, a Claude Managed Agents tutorial that builds a real M&A data room into a versioned memory store and then queries it. Two other items supply the notebook's parts: `prompts/` holds the agents' prompts, and `utilities.py` holds the notebook's functions. Everything else in the directory exists to set that notebook up. The student should therefore complete the setup, open the notebook, and run it from top to bottom on the worked example.